`statuses[]` is the query parameter that filters the Admin API's `GET /v1/organizations/invites` for a Claude Enterprise organization. Without it, the endpoint returns invites in all three states (`pending`, `accepted` and `expired`), most recent first. Each occurrence of the parameter names one state, so `statuses[]=pending` limits the list to pending invites, and a second occurrence such as `statuses[]=accepted` adds another state.